# Troubleshooting a Python Web Page Summarizer Built on Claude Haiku

These entries cover a script that downloads a page with the Python `requests` library and summarizes it with Claude Haiku (`claude-haiku-5-5`) through the Anthropic Python library, as the Claude Cookbook recipe for web page summaries does.

## Symptom: a Wikipedia URL returns status 403

The failure happens before Claude is called. Wikimedia asks clients to identify themselves in the `User-Agent` HTTP header and refuses the default one that python-requests sends. Pass an identifying header with the request:

```python
import requests

url = "https://en.wikipedia.org/wiki/96th_Academy_Awards"
headers = {
    "User-Agent": "claude-cookbook-example/1.0 (https://github.com/anthropics/claude-cookbooks)"
}
response = requests.get(url, headers=headers, timeout=30)
```

## Symptom: the script prints "Failed to fetch the web page" and exits

This is the recipe's status check doing its job. The page body is kept only when the server answers with 200. Any other status is printed, and the program ends with `exit(1)`, so no prompt is built from a failed download:

```python
if response.status_code == 200:
    page_content = response.text
else:
    print(f"Failed to fetch the web page. Status code: {response.status_code}")
    exit(1)
```

Read the printed code. For a Wikipedia page, a 403 points back to the `User-Agent` header.

## Symptom: the first block of Claude's reply isn't the summary

The reply from `client.messages.create` holds a list of content blocks, each with a `type`. That list may open with a thinking block, so the first position can't be trusted to hold text. With `response` now holding the Claude API reply, filter on the type and join what remains:

```python
summary = "".join(block.text for block in response.content if block.type == "text")
print(summary)
```